**I need to reproduce a bug from version 1 of our Managed Agents agent, minus its system prompt. Pinning and overriding are separate object types, so I guess I have to pick one?**

You can do both in one object. The `agent_with_overrides` form in Claude Managed Agents (beta) takes an optional `version` beside the agent's `id`, and the overrides are applied on top of whichever version that selects. Without `version`, the base is the agent's latest version. The overridable fields are `model`, `system`, `tools`, `mcp_servers` and `skills`; any you omit come from the referenced version. In the Python SDK:

```python
session = client.beta.sessions.create(
    agent={
        "type": "agent_with_overrides",
        "id": agent.id,
        "version": 1,
        "system": None,
    },
    environment_id=environment.id,
)
```

This session uses version 1's model, tools, MCP servers and skills, and has no system prompt.